**Magic numbers in our request validator**

*Someone hardcoded Claude Opus 5.5's limits in our codebase. Is there an official way to fetch them, or do we scrape a web page?*

No scraping is needed. The Models API lets you query the limits and capabilities of Claude Opus 5.5 programmatically, so your validator can get them from the platform and drop the hand-copied constants. On the Claude API, the model's ID is `claude-opus-5-5`.

To check the values already in your code, Claude Opus 5.5 has a 1M-token context window and a 128K max output on the synchronous Messages API. Up to 300K output tokens is possible in beta on the Message Batches API with the `output-300k-2026-03-24` beta header, a case a single hardcoded output cap would miss.